**A tuned agent setting that a model swap leaves behind**

Consider an agent saved with a deliberately chosen effort level. A session then replaces its model with a bare string:

```json
{
  "agent": {
    "type": "agent_with_overrides",
    "id": "agent_abc123",
    "model": "claude-opus-5-6"
  },
  "environment_id": "env_abc123"
}
```

In Claude Managed Agents (beta header `managed-agents-2026-04-01`), this session uses the default effort level of `claude-opus-5-6`, because the agent's own level is dropped once the model is overridden. Getting a specific level requires writing `model` as an object and including the `effort` key inside the override.